Creating a PDF or changing its form in Claude corresponds to a group of six tools. A new file goes with `generate_pdf_document` and a duplicate with `copy_pdf_document`. Combining and dividing files go with `merge_pdf_documents` and `split_pdf_document`, while `compress_pdf_document` and `convert_pdf_document` cover compression and format conversion. These six are part of the 20 tools supplied by PDF.net, the Claude marketplace plugin that connects to pdf.net.